**Q: After I've answered all the per-agent questions in the multi-agent-swarm launch command, where do my answers end up? Does it go on to launch?**

They become a task list saved at `.daisy/swarm/tasks.md`, and the launch does follow. In the command shown by the command-development skill of Anthropic's plugin-dev plugin for Claude Code, Claude is given five steps to take once every agent's task details are collected:

1. Ask for the project name.
2. Generate the task list in the proper format.
3. Save it to `.daisy/swarm/tasks.md`.
4. Show the user the file path.
5. Proceed with the launch using the generated task list.